**Q: Since I'm running the AthenaHQ plugin inside Claude, I expect to read the answers Claude itself gave about my brand. That works, right?**

It does not. In Claude-authenticated sessions of the AthenaHQ plugin, Claude-sourced answer text is excluded from returned results. The exclusion also covers the prompt, source and finding records derived from those answers. AthenaHQ measures how brands appear across AI answer engines, and the other engines it supports remain available in such a session. So results returned in a Claude-authenticated session can draw on those other supported engines, but they leave out the text of Claude's answers and the records built from them.